Sensitive actions in the Claude Admin API are requests that can change who has access to a Claude Console organization, weaken its protections, or move its data. Inviting someone with `POST /v1/organizations/invites` is one example. By default, API keys of every type are barred from performing them. The intended credential is an access token with the `org:admin` scope, which is short-lived and so limits the harm if it leaks.